**Q: Where do organizations commonly put agentic coding tools to use?**

Four applications come up in Anthropic's article "How to scale agentic coding across your engineering organization." The first is legacy system modernization, meaning migration of older codebases to current platforms. The second is faster onboarding, where new engineers query the codebase directly. The third is incident response assistance, with SRE and DevOps teams building agents for common operational issues. The fourth is broader technical participation, which brings in product managers and designers. Anthropic presents these four as starting points rather than an exhaustive list of what agentic coding tools, which handle multi-step tasks with broad context, can be used for.